Hana builds a dispatch console that rings field technicians into Zoom meetings by telephone. Her log needs to separate a technician who hung up from one who never picked up.

The partner-built Zoom plugin's troubleshooting guide, covering Zoom Windows Meeting SDK v6.7.2.26830, documents phone error codes that make the distinction:

- 0 `PhoneFailedReason_None`: initial status
- 1 `PhoneFailedReason_Busy`: the telephone service is busy
- 2 `PhoneFailedReason_Not_Available`: service not available
- 3 `PhoneFailedReason_User_Hangup`: the user hung up
- 4 `PhoneFailedReason_Other_Fail`: other failure
- 5 `PhoneFailedReason_No_Answer`: no answer

Hana can record code 3 as a hang-up and code 5 as an unanswered call. Codes 1 and 2 describe the service, not the technician, and code 4 is the catch-all. Code 0 marks the starting status.